**Our MCP app's tool results are getting big because the widget needs image and geometry data. Does the build-mcp-app skill have guidance on this?**

It does, in `references/payload-budgeting.md`. That file, shipped with the `build-mcp-app` skill in the `mcp-server-dev` plugin, addresses three things: the size caps that hosts place on tool results, the prune-then-truncate approach, and fetching heavy assets via `callServerTool`, the `App` method a widget uses to call a tool on the server. The skill's main instructions name a geometry or image fetcher as an example of such a widget-only helper tool, and note that setting `visibility: ["app"]` under the tool's `_meta.ui` hides it from Claude's tool list.